A contributor investigating an ownership alert wants to see what the marketplace originally knew about a publisher listed as "AcmeTools", but searching the repository for that exact capitalization turns up nothing in the ownership records.

The record she needs is `.github/owner-baseline.json`, the baseline file of the `owner-liveness-sweep` action in anthropics/claude-plugins-community. It maps each owner login to the GitHub account id that the login resolved to when first recorded. Logins in the file are lowercased, so she should search for `acmetools`. The id stored there is what the sweep compares live results against: if the login now resolves to a different account id, the sweep raises `identity_changed` and fails the run.